**When to define pass/fail checks for an Agent Skill**

What counts as good output from an Agent Skill is often unclear until the skill has produced something. For that reason, the first eval round runs with just prompts, descriptions of expected output and optional input files. Once you have looked at the results, you write down checkable statements of what the output must contain or achieve, for instance "The chart shows exactly 3 months". These statements are called assertions.